The output template of the `/comps` command in Anthropic's anthropics/financial-services repository labels Revenue and EBITDA as LTM (last twelve months) and Growth as YoY (year over year). Above the tables, the header names the sector and the companies, gives an as-of date, and states that figures are in USD millions. The header lines in the template read:

```
[SECTOR] - COMPARABLE COMPANY ANALYSIS
[Company 1] • [Company 2] • [Company 3] • [Company 4]
As of [Date] | All figures in USD Millions
```